**Attaching by name fails for a stopped Claude Code session**

Restarting a stopped Claude Code background session by attaching to it requires the session's short ID, because a name opens a session only as long as its process is alive. Apart from that case, a fragment of the name is enough to identify a session on Claude Code v2.1.290 or later, as in `claude logs "auth refactor"`. The two commands that take a partial name this way are `claude logs` and `claude attach`.